# Decision guide: remote control or SSH for Claude Science

Claude Science can reach a server, lab machine or cluster in two ways. Remote control, the recommended one, takes one command run on the machine and connects over HTTPS. SSH connects from the Claude desktop app.

**Do you want limits on what code can touch?** Choose remote control. Code runs in a sandbox that limits which files and sites it can reach. Over SSH, Claude runs shell commands as you, without a sandbox.

**Does a firewall block remote control, or do you already use SSH?** Choose SSH. Your computer then needs to stay awake, with the app open, while Claude works.

**Do you need several servers or clusters in one chat?** Choose SSH, which is the way to run jobs on more than one of them in the same chat.

**Do you need your own computer plus one remote machine?** Remote control covers this, because a single chat can use your own computer and a machine connected with remote control. If your own computer runs Linux, turning on **Let Claude Science run code on this computer** runs code directly on it in a sandbox, with access to installed software but less file protection than a virtual machine. That needs desktop app version 19.28495 or later and Linux kernel 5.14 or later, and on Team and Enterprise plans an Owner must allow it.

**Will you need Claude in Chrome?** Claude can't use Claude in Chrome in a chat whose only machine is connected with remote control, and disconnecting the machine doesn't change that. Start a separate chat for Chrome work.